Before sessions on a self-hosted Claude Managed Agents server can use `environment_variable` vault credentials, four settings must be in place. Three supply the gateway's key file, its certificate authority's PEM certificate, and the proxy address that sandboxes use: `egress.gateway_key_file`, `egress.ca_cert_file`, and `egress.gateway_proxy_address`. Adding them alone causes a failed startup, because the egress gateway is disabled by default and the server rejects its other settings in that state. The fourth setting, `egress.gateway_enabled: true`, resolves this.